**Decision guide: Fable 5.2 or Fable 5.1 in Claude Code 2.1.321**

Claude Code 2.1.321 added Claude Fable 5.2, model ID `claude-fable-5-2`, and made it the default Fable model. Its context window is 1M tokens. It is priced at $8/$40 per Mtok (million tokens), and cache reads for this model cost $0.20/Mtok.

What happens to you depends on your saved model pick and your plan.

**You saved Fable 5.1 and you are on Pro or Max.** Your pick moves to `fable` at once.

**You saved Fable 5.1 and you are on Team or Enterprise.** Your pick moves to `fable` only once your organization allows it.

**Your pick moved and you want Fable 5.1 again.** Switch back by naming the model:

```
/model claude-fable-5-1
```

**Your pick moved and you are content with the change.** Nothing needs doing, since Fable 5.2 is the default Fable model in this release.

Model migration is not the only place where 2.1.321 defers to the organization. If you use Claude in Chrome tools provided by an app that runs Claude Code, for example the Code tab in the Claude desktop app, those tools now follow your organization's Claude in Chrome policy. A Team or Enterprise user who sees unexpected behavior in either area can check what the organization has allowed.